**Couldn't find `claude_tag` at the top level of the Python client. Where is it, and do we qualify to use it?**

Look under the beta namespace. In the Python SDK, the Claude Tag API's methods live at `client.beta.organization.claude_tag`, with resources such as `slack_channels` and `bundles` below that:

```python
client = anthropic.Anthropic()

channel = client.beta.organization.claude_tag.slack_channels.retrieve(
    "slch_011CZkZmRt4vNq8sHbYw2KdX",
    include_inherited=True,
)
```

The Claude Tag API is a beta feature, and its beta header is `experimental-claude-tag-2026-10-21`. Eligibility depends on your organization type: the API is available to Claude Enterprise organizations only. The client above also needs an Enterprise Admin API key stored in the `ANTHROPIC_API_KEY` environment variable.